**Letter to a consultancy that deploys one product into many clients' Anthropic organizations**

You asked whether your product can hard-code one top-tier Claude model for every client. Make the model id a per-client setting, because several rules follow the organization that sends the request.

Take Claude Mythos 5.2 (`claude-mythos-5-2`) first. It is reserved for organizations verified through Anthropic's verification programs, the Cyber Verification Program being one of them. A client outside those programs should call Claude Fable 5.2 (`claude-fable-5-2`), which is the same model: capabilities, limits, per-token pricing and API behavior all match. That makes `claude-fable-5-2` the safer default of the two.

For a verified client, ask next where its traffic runs. Claude Mythos 5.2 is served on the Claude API and on Claude Models on Google Cloud (Anthropic managed). Check the model's docs page before promising any other platform. The docs do not list it for Claude Platform on AWS, and Claude Mythos 5.1 is not offered there.

Data retention comes third. Claude Fable 5.2 and Claude Fable 5.1 are Covered Models, which require 30-day retention. If a client's organization is set to zero data retention (ZDR), requests to either model fail with `400 invalid_request_error`, and Claude Fable 5 gives the same answer. On Claude Fable 5.1, ZDR is possible only with Anthropic's express authorization.

Three more points belong in your proposals. Structured outputs are unavailable on Claude Fable 5.2 in a CMEK organization, so a feature built on them needs another path there. Priority Tier cannot be promised for Claude Fable 5.2, since the model has none. Its rate limit stands alone, separate from the pool that Claude Fable 5.1 and Claude Fable 5 share, so size it independently.